`actor` and `resolved_by` are two top-level objects in the example response of Get Spend Limit Increase Request, a beta organization endpoint of the Claude API. In the example, both have the same shape, with `type` set to `"user_actor"`:

```json
{
  "deleted": true,
  "email_address": "email_address",
  "name": "name",
  "type": "user_actor",
  "user_id": "user_01WxYzAbCdEfGhJkMnPqRsTu"
}
```

The `deleted` field is a boolean, and the other values shown are strings.